Getting a Zoom meeting running inside a React Native app typically begins on the backend, which issues an SDK JWT for the mobile client. From there the app takes over: it calls `initSDK` to initialize the Zoom Meeting SDK, then joins or starts the meeting. Last, it manages the meeting lifecycle and calls `cleanup` at teardown. This four-step sequence is the typical flow given by React Native Meeting Embed, a guide in the Zoom plugin for Claude in anthropics/knowledge-work-plugins.